# Glossary for an Enterprise Frontier Safeguards bucket on Amazon S3

The terms below come from the AWS CloudFormation setup for customer-managed storage in Enterprise Frontier Safeguards (EFS) on Claude Platform.

**Storage template.** A CloudFormation file whose single stack builds one S3 bucket for retained data, transcripts and review files, the KMS key that encrypts it, and seven roles that Anthropic assumes. Deploy only the file that the Claude Console supplies, unchanged.

**Review copy.** The published `customer-bucket-setup.yaml`, meant for reading. It carries `o-xxxxxxxxxx` in place of Anthropic's AWS organization ID and must not be deployed.

**`OrganizationId`.** The Anthropic organization id, entered exactly as received. The AWS Organizations id is the wrong value: every assume-role call needs an external id derived from the Anthropic one.

**`BucketName`.** Lower-case letters, digits and hyphens without dots, matching `^[a-z0-9][a-z0-9-]{1,61}[a-z0-9]$`.

**`RoleDigest`.** Twenty hexadecimal characters (`^[0-9a-f]{20}$`) that begin the SHA-256 of `anthropic-efs:<OrganizationId>:<UserProfileId>/<BucketName>`. With no user profile ID, that part and its leading colon drop out. Anthropic cannot find the roles under any other value.

**`TranscriptsExpiryDays`.** The age at which files in `transcripts/` and `review-summaries/` expire: "28" by default, 1 to 28 allowed, changed only if Anthropic gives another number. A summary follows `ReviewExpiryDays`, the review-file setting, when that is shorter. The expired file lingers as a noncurrent version for 3 more days, and removal can lag because S3 rounds each step up to the next midnight UTC and works in the background.

**Test setup.** The Console check run after deployment. It and later checks read the bucket's configuration, try the roles (some attempts are supposed to be refused), and write, read and delete a small object under `verify/` or `safeguards-data/verify/`. The transcripts check writes and deletes its object under `transcripts/test-setup/`.